Greptile's plugin for Claude Code provides tools in three areas. For managing pull requests, it can list them and filter them by repository, branch, author or status. It gives access to detailed code reviews. It also searches across all feedback that Greptile, an AI code review agent for GitHub and GitLab, has generated.